**The Files API on both sides of a Skill run**

The Files API moves files into and out of Agent Skills, which run in the code execution environment of the Claude Messages API. On the input side, a developer uploads a file with the Files API and references it in the Messages request through a container upload block. On the output side, the response reports a `file_id` for each document the Skill created, and the Files API downloads the content by that ID.